# Architecture decision record: tools for a travel agency back office

**Context.** An assistant built on the Claude API Messages endpoint will help agents assemble itineraries. Claude Platform offers server tools, which Anthropic runs with no handler code from us, and client tools, whose calls our application must execute and answer with a `tool_result`.

**Decision 1: reading the public web.** For recent news about destinations we choose web search, which reaches past Claude's knowledge cutoff and cites its sources. For a known ferry timetable page or PDF brochure we choose web fetch, which retrieves the full content of specified webpages and PDF documents. Both are server tools.

**Decision 2: filling in a supplier's web form.** Reading is not enough here. The browser use tool navigates, reads and interacts with webpages in our own browser environment. It is a client tool, so we build and run that side.

**Decision 3: the old desktop ticketing program.** It is not a webpage, so we choose the computer use tool, which takes screenshots and drives the mouse and keyboard in a desktop environment. Anthropic publishes its schema, and our application performs every action.

**Decision 4: the partner's remote MCP server.** One hotel partner exposes its tools over the Model Context Protocol (MCP). The MCP connector links the Messages API to remote MCP servers without a separate MCP client, and it is classed with the server tools.

**Decision 5: difficult routings.** A faster executor model handles requests. The advisor tool, a server tool, lets it consult a higher-intelligence advisor model mid-generation.

**Consequences.** We own two handlers: browser use and computer use.